Project skills in Claude Code live in `.claude/skills` inside the root directory of a repository. They are folders of task instructions that get committed to version control together with the code. Because they travel with the repository, anyone who clones it receives these skills automatically, and the entire team works from the same set.